# Pull request comments: token estimator for a web testing agent

The agent under review runs on Claude Sonnet 5 through the Claude API. It declares `browser_toolset_20260801` with all four optional members enabled, `text_editor_20250728` for writing reports, and one custom tool. The pull request adds this Python estimator:

```python
BROWSER_TOOLSET = 6610
TEXT_EDITOR = 745

def estimate_input(prompt_tokens):
    return prompt_tokens + BROWSER_TOOLSET + TEXT_EDITOR
```

**Comment 1, on `BROWSER_TOOLSET`.** About 6,610 is the default-member figure for supported models other than Claude Sonnet 5. On Claude Sonnet 5 it is about 6,670. Both numbers include the tool use system prompt along with the member definitions. The four optional members add about 880 more.

**Comment 2, on `TEXT_EDITOR`.** Listing it separately is right, because tools used alongside browser use (computer use, bash, the text editor or your own tools) keep their own token costs. The value is wrong, though: 745 belongs to Claude 4.6 and earlier models. Claude 4.7 and later models and Claude Mythos Preview take 974.

**Comment 3, on the custom tool.** Its definition is missing from the sum.

**Comment 4, on tool results.** Screenshot and zoom images in tool results are billed as image input. Text results such as accessibility trees, page text, and console or network entries also consume tokens. The function ignores all of them.

Suggested revision:

```python
BROWSER_TOOLSET = 6670   # approximate, Claude Sonnet 5, default members
OPTIONAL_MEMBERS = 880   # approximate, all four enabled
TEXT_EDITOR = 974        # Claude 4.7 and later, Claude Mythos Preview

def estimate_input(prompt_tokens, custom_tool_tokens, tool_result_tokens):
    fixed = BROWSER_TOOLSET + OPTIONAL_MEMBERS + TEXT_EDITOR
    return prompt_tokens + fixed + custom_tool_tokens + tool_result_tokens
```

Revisit the constants if members are later disabled with `configs`, since that lowers the toolset's count.